**Decision guide: choosing among the Harvey MCP server's tools in Claude**

The Harvey MCP server is the component that exposes Harvey's legal functions to Claude as named tools. It has five of them, and the task at hand points to the one whose name fits.

*Is the question a general legal inquiry?* The server supports these, and the tool with the matching name is Ask Harvey.

*Does the task call for analysis over a Vault project?* Analysis of this kind is also supported. The tool named for it is Ask Harvey About Vault Project.

*Is it a research question that draws on a knowledge source?* Ask Harvey With Knowledge Source is the tool named for that case. Harvey's Claude marketplace listing states that research questions are supported for select knowledge sources, so a user should not assume that every source is covered.

*Is it unclear which Vault projects can be reached?* List Vault Projects answers that. It is one of two discovery tools, meaning tools that report what is available for access.

*Is it unclear which knowledge sources can be reached?* The second discovery tool, List Knowledge Sources, lists the available ones.

Because research support is limited to select knowledge sources, List Knowledge Sources is a practical first step before a research question. Harvey's listing gives the purpose of both discovery tools in these words: "so you always know what is available for access."